Catching risk early, spotting product bugs that impact key customers, influencing roadmap decisions, tracking competitor moves and understanding what customers say in their own words are five uses described in one Claude marketplace listing. The listing attributes them to teams in sales, marketing, product and CX, short for customer experience. By that account, those teams do this work using Claude together with the Rippit plugin.